A startup making an AI tutor for corporate training wants to promise buyers that safety data can live in the buyer's own storage. Its developer is ready to begin the setup today, and the startup has no account contact at Anthropic.

Approval comes first. Enterprise Frontier Safeguards (EFS) keeps customers' safety data in a bucket held by the vendor or the customer, and offering it to customers is a Claude Platform beta that requires Anthropic's approval. A company asks its Anthropic account team about approval. One without an account team, like this startup, contacts the Anthropic sales team at https://claude.com/contact-sales.

Order matters too: if the startup is not yet approved to use EFS itself, it has to apply for EFS first. On Amazon Bedrock, applying follows a separate guide, "Offer Enterprise Frontier Safeguards on Amazon Bedrock."